OpenTelemetry support in the Claude API lets the API emit trace data about its own work. The API can produce a span (one timed unit of work in a trace) for each model request and for each tool use that it runs. These spans cover Messages API requests and Managed Agents sessions. Once export is set up, you view the traces in your observability platform, and your application code needs no changes.